A published artifact page falls outside Anthropic's Business Associate Agreement (BAA), as does an artifact in Code (local mode) or in Cowork (local mode). Access within a Claude Enterprise organization does not change that status. Where a Primary Owner has activated HIPAA compliance and accepted the agreement, the one eligible kind is Artifacts in chat.